**Getting a validation report for a plugin marketplace in Rust**

A `BetaPluginMarketplaceValidationReport` can be obtained in two ways with the Anthropic Rust SDK, one for an archive and one for a repository. Both are `POST` requests, to `/v1/organizations/plugin_marketplaces/validate_archive` and to `/v1/organizations/plugin_marketplaces/validate_repository`, and neither path contains a marketplace ID. For the archive, the beta method is `validate_archive(PluginMarketplaceValidateArchiveParams)`; for the repository, it is `validate_repository(PluginMarketplaceValidateRepositoryParams)`. Each is called on `client.beta().organization().plugin_marketplaces()`.

```rust
// params: PluginMarketplaceValidateRepositoryParams
// returns BetaPluginMarketplaceValidationReport
client.beta().organization().plugin_marketplaces().validate_repository(params).await
```